Two things are on the wish list at a wine distributor: a chart of finished Claude courses for each regional sales team, and a gift card for anyone who earns a course badge. The sales director also wants a quick look at the numbers this afternoon, before any code exists.

The chart and the gift cards both suit the Claude Academy enrollments endpoint of the Admin API, which returns one record per member per course. A script can match completed courses against the distributor's own list of teams, and it can pick out the members who earned a badge. The same endpoint can feed a learning management system. It is open to Claude Enterprise organizations only, and not to those with HIPAA readiness enabled.

For this afternoon, the director needs no developer: **Org reports** in Claude Academy shows the organization's report without writing code.